**Anthropic's Prompt Engineering Interactive Tutorial and the Courses Around It**

Anthropic publishes educational material in the GitHub repository anthropics/courses. The repository holds five courses, and Anthropic suggests taking them in this order: Anthropic API fundamentals, Prompt engineering interactive tutorial, Real world prompting, Prompt evaluations, and Tool use. A learner who follows that sequence reaches the prompt engineering tutorial second. The course before it covers the essentials of working with the Claude SDK, and the course after it shows how to incorporate prompting techniques into complex, real world prompts.

The Prompt Engineering Interactive Tutorial states its purpose in its introduction: it is intended to provide "a comprehensive step-by-step understanding of how to engineer optimal prompts within Claude." Four learning goals follow from that purpose. After completing the course, a learner should be able to master the basic structure of a good prompt, to recognize common failure modes and learn the '80/20' techniques that address them, to understand Claude's strengths and weaknesses, and to build strong prompts from scratch for common use cases.

The material is divided into 9 chapters and an appendix of even more advanced methods. Every chapter pairs a lesson with a set of exercises, a design meant to give learners many chances to practice writing and troubleshooting prompts themselves. Anthropic intends the chapters to be worked through in order, and the starting point is `01_Basic Prompt Structure`.